Developers working with the Zoom Meeting SDK on Windows need to know which interface methods their C++ listener classes must provide and how to write them properly. Anthropic's knowledge-work-plugins repository on GitHub addresses this in its partner-built Zoom plugin for Claude. The relevant file, `skills/meeting-sdk/windows/references/interface-methods.md`, carries the title "Virtual Method Implementation Guide".